**`credential_read_only` and `domain_read_only` from the Claude Tag API**

*Our sync job updates bundle credentials and domain entries, and a few items come back with these two codes. What should the job do with them?*

Hand those items to someone who can edit them in claude.ai. For both codes, the fix is to make the change there rather than through the Claude Tag API, which is in beta and available on Claude Enterprise plans. `credential_read_only` concerns a credential, which lets Claude call a service without seeing its secret. `domain_read_only` concerns a domain entry, which allows or blocks requests to a host.

Your job can detect either value in `error.details.error_code`, record the bundle and item IDs, and flag the change for manual handling in claude.ai.